# How to get Git over SSH working in Claude Code's Bash sandbox

With Bash sandboxing on, Claude Code runs Claude's shell commands in a sandbox that limits where they write and which hosts they reach. When a sandboxed Git command fails over SSH, work through these checks.

1. **Allow the Git host without a port.** Add it to `sandbox.network.allowedDomains`. An entry like `github.com:443` leaves out port 22. If a Bitbucket Cloud remote uses `ssh.bitbucket.org`, list that host as well, since `bitbucket.org` doesn't cover it.
2. **Check any corporate proxy.** It has to permit port 22.
3. **Make the key readable.** From v2.1.341 on, Claude Code hides most of `~/.ssh` by default. Add your key file and any `~/.ssh/config` file to `sandbox.filesystem.allowRead` in `~/.claude/settings.json`. Every sandboxed command can read the key after that. Then review your `sandbox.credentials` and `sandbox.filesystem.denyRead` entries to confirm the key file is readable.
4. **Use a key file.** The SSH agent's socket is blocked by default.

This example uses a key named `id_work`:

```json
{
  "sandbox": {
    "network": { "allowedDomains": ["github.com"] },
    "filesystem": { "allowRead": ["~/.ssh/id_work", "~/.ssh/config"] }
  }
}
```

## If Git still fails

Take those `allowRead` entries out again and pick one of two routes. You can switch the repository to an HTTPS remote from a terminal outside Claude Code. Or you can add `git fetch *`, `git pull *`, and `git push *` to `sandbox.excludedCommands`, the list of patterns for commands that can run unsandboxed. Git commands excluded this way can reach any host. Have Claude leave `cd` and `git -C` out of them, because either one can keep the command sandboxed.